A service account is a non-human identity in a Claude Console organization, and its ID takes the form `svac_...`. Two kinds of credential act as a service account: service account keys and Workload Identity Federation (WIF) tokens. The Claude Admin API can create service accounts and manage existing ones. Its service-account endpoints require an access token with the `org:admin` scope, the same rule that applies to the federation-issuer and federation-rule endpoints. A Console Admin API key (`sk-ant-admin...`) does not work on any of these three groups of endpoints.